# `Skills, commands and agents from ... were not loaded: that repository isn't trusted yet`

Claude Code prints this message when it has left out the skills, commands and agents that come from a repository. The stated cause is that the repository isn't trusted yet. The behavior belongs to workspace trust: as long as a repository lacks trust, Claude Code doesn't load any of those three kinds of items from it.